**Where to change or revoke an invited person's artifact access**

To see whom you've invited to a Claude artifact, adjust their access, or remove them, open the artifact's Share menu. Removing a person ends their access immediately. Look under Guests if you're on a Team or Enterprise plan, or usually just after your own name on Pro, Max, or Ultra. An invitation nobody has accepted sits under Pending invites, and its expiry shows when you point at it or reach it by keyboard. Email invitations are in beta on these five plans.